"Will change" and "won't touch" are the two column headings of the scope table in an eval hill-climbing plan. Hill-climbing means changing a Claude-powered app round by round and rerunning a fixed eval to move a metric. The table is confirmed with the user before any file is edited, and one glance should reveal exactly which files and knobs are in play. A system prompt file might appear under "will change" while the grading script appears under "won't touch."